A `PostToolUse` hook with the matcher `Write|Edit` lets a Claude Code plugin run a bundled script after every `Write` or `Edit`. Put this in `hooks/hooks.json` at the plugin root:

```json
{
  "hooks": {
    "PostToolUse": [
      {
        "matcher": "Write|Edit",
        "hooks": [
          {
            "type": "command",
            "command": "\"${CLAUDE_PLUGIN_ROOT}/scripts/format.sh\""
          }
        ]
      }
    ]
  }
}
```

The hook's command points into the plugin through `${CLAUDE_PLUGIN_ROOT}`. Save the script itself at `scripts/format.sh` in the plugin and make it executable.